**Q: Reports and saved searches with Claude's NetSuite plugin: which tools?**

Four tools cover them, two for each. For reports, the NetSuite listing in the Claude marketplace includes `ns_listAllReports` and `ns_runReport`. For saved searches, it includes `ns_listSavedSearches` and `ns_runSavedSearch`. Both pairs follow one naming pattern, with a "list" tool alongside a "run" tool. Watch the exact spelling, because the two list tools differ slightly: the report one contains "All" (`ns_listAllReports`), while the saved search one does not (`ns_listSavedSearches`). The run tools use the singular forms, `Report` and `SavedSearch`.